Shutting Claude down across an organization's Slack, in channels and in direct messages alike, takes one switch. While it is off, each mention and direct message receives only a reply saying that Claude Tag has been turned off for the organization. The switch sits at the top of the Claude Tag admin page and is named `Enable Claude Tag`, or `Enable Claude Tag for your organization` for those on the earlier admin page.